**I want audio plus transcripts from Zoom RTMS, and a colleague told me the media type value for that is 9. Is she correct?**

She is. In Zoom Realtime Media Streams (RTMS), media types are bitmasks, according to the zoom-rtms skill in the partner-built Zoom Plugin, and you combine them with a bitwise OR. The values are:

| Media type | Value |
|---|---|
| Audio | 1 |
| Video | 2 |
| Share | 4 |
| Transcript | 8 |
| Chat | 16 |
| All | 32 |

Audio together with Transcript is therefore `1|8 = 9`, which is the very example the skill uses. All has its own value, 32.